**Sixty tuned prompts and a launch next week**

The engineer behind a museum audio-guide generator has sixty prompts tuned for Claude Sonnet 5, and she has blocked out a week to rewrite them all before switching to Claude Sonnet 5.5. A rewrite is probably unnecessary. Existing Claude Sonnet 5 prompts should perform well on Claude Sonnet 5.5 without changes, and the prompting patterns for Claude Sonnet 5 remain a reasonable starting point. She can move the prompts over as they are and adjust only where she observes a specific problem. The effort level, which controls how much the model thinks, does need retesting, because the levels are recalibrated on Claude Sonnet 5.5.

Her backlog also holds a very hard, long-running job: an agent that restructures the museum's entire catalog system over many steps. For the hardest long-horizon work like that, an Opus model is the better choice than Claude Sonnet 5.5.